**Separate read and write tools on an MCP server**

Separating read tools from write tools is a design practice for MCP servers, which give Claude tools to call. An operation that only reads data, like finding meeting rooms, goes in one tool, and an operation that changes data, like booking a room, goes in another. The split matters in chat when Claude is in Manual mode and asks before using a tool: people can always allow the search tool and skip confirming every lookup. Had both operations shared a single tool, always allowing searches would allow bookings as well.